`/ip-legal:clearance`, a trademark triage skill in Anthropic's claude-for-legal repository, tells Claude never to conclude "not confusingly similar." When uncertain, Claude is to write "Similar marks found — confusion assessment required before adoption." or "Factors cut both ways; attorney judgment required." The skill permits the statement "no similar marks found in the databases searched" on one condition, which is that a real search was run. Otherwise its no-search fallback applies.